The troubleshooting entries on sign-in for Claude Enterprise MCP tunnels help diagnose a failed OAuth verification. They apply when a member has connected an MCP server's connector in claude.ai, signed in, and approved access, but the connector doesn't show as connected. Find the symptom that you observed among those entries. A working setup would have ended with the connected status.